**Q: I'm on a marketing team and I'm honestly not much of a data person. If we add the Contentsquare plugin to Claude, what would I actually do with it? Do I need to learn a query language?**

Going by Contentsquare's listing in the Claude marketplace, you ask in ordinary words. The listing invites you to "Ask Claude natural language questions about your analytics," so the intended way to work is conversation with Claude. Its stated purpose for the Contentsquare plugin is to let you "quickly understand everything your users are doing and why, directly from Claude." Contentsquare is described there as an experience analytics platform for digital businesses, so the questions concern user behavior, covering both what your users did and the reasons behind it.